A toy retailer's marketing lead is five days into a two-week spring sale and asks whether it is ahead of the previous one. Setting five days against a finished sale's total would not tell her. In Anthropic's anthropics/commerce-agents repository, the merchant agent's `performance-insights` skill calls this pace against a comparable, meaning the last run of the same thing or peers at the same point in the cycle. The agent is to fetch the comparable as its own `query_metrics` series, name it, say why it is comparable, and state the gap at the same point in the cycle instead of the two totals. When the data holds no comparable, as with a first run or first season, the agent says so, gives the pace on its own terms, and offers the nearest substitute the data holds, labeled as a substitute.